When a QuickBooks transaction has no receipt, knowing how it entered the books can help explain why. The month-end-prep skill in Anthropic's small-business plugin distinguishes bank feeds from manual entries for this purpose, and cautions that neither indicates a problem by itself. Its QuickBooks reference notes that manual entries often have no memo, while a bank-feed transaction can be recognized by the text "bank feed" or something similar in its `PrivateNote` field.